**Custom connector (Claude Tag)**

**Custom connector** is the last option in Claude Tag's **Add a connector** dialog. It connects a service that the built-in list doesn't show. That list covers common services only, and any app with an API can be connected. A connector gives Claude its own credential for a tool so it can act there from Slack channels. After selecting **Custom connector**, the admin picks the **Credential type** that matches how the service authenticates, such as Bearer or Basic. Adding connectors in **Organization settings > Claude Tag** requires the **Owner** role or the **Claude Tag Admin** permission.